Agent config and environment config split a Claude Managed Agents setup along a clear line. The agent config defines the agent itself: its tools, its skills, its model and its system prompt. The environment config defines the sandbox, which is the place where the agent runs. A developer supplies both, and each run of the agent is called a session.